**`scopes` in `bootstrapOidc`**

`scopes` is a string attribute of Claude Desktop's `bootstrapOidc` object (since 1.10628.0), with individual scopes separated by spaces. The token that results from the browser sign-in must have an audience matching what the bootstrap server validates, the bootstrap server being the organization's HTTPS endpoint for per-user configuration. An empty value is the likely cause when the identity provider shows `AADSTS900144` (Entra) or `invalid_request: scope`, since the value is required.

```json
"scopes": "<scope-1> <scope-2>"
```